# One @mention, start to finish: the Linear × Claude Managed Agents bridge

This sequence follows a single request through the bridge server in the Linear quickstart of `anthropics/claude-quickstarts`, as its setup guide describes it.

**Before the mention.** The agent must exist in Linear as an app user, or it will not be in the @-picker. That user is created by the OAuth request parameters `actor=app` and `scope=app:assignable,app:mentionable`. A personal `LINEAR_API_KEY` will not create it.

**The mention.** Someone @mentions the agent or assigns it an issue. Linear posts to `/linear-webhook` with `agentSession.id`, `organizationId` and issue context, and no callback URL. The bridge creates a Managed Agents session whose `metadata` holds `linear_session_id` and `linear_org_id`.

**The session goes idle.** Anthropic posts to `/managed-agents/webhook`. The `session.status_idled` payload is deliberately thin, only `{type, id}`. It identifies the session and contains neither the agent's output nor a callback URL.

**The filter.** An idle event is not necessarily about this mention. A workspace webhook fires for every session in the Anthropic workspace, including those of other agents, scripts and teammates. The handler must call `sessions.retrieve(id)`, look for its own `metadata` keys, and answer 204 for any session that is not its own.

**The fetch.** For a session that belongs to the bridge, `sessions.events.list(id)` supplies the output. The guide summarises the pattern as "Push the signal, pull the data", which keeps retries cheap and means the data is never stale.

**The reply.** The bridge posts the comment to Linear as the app, authenticating with the OAuth token.